**`user_profiles` on the Anthropic Ruby SDK's Google Cloud client**

`user_profiles` calls on the Google Cloud client of the Anthropic Ruby SDK used to raise `NotImplementedError`. Version 2.3.0, released on 2026-10-23, added user profiles to that client and sent them to the organization endpoint. The organization endpoint itself had been added three days earlier in version 1.81.0 (2026-10-20), the same release that switched the Google Cloud client to the v1 endpoints.